**Q: My TypeScript Agent SDK UI shows one row per tool call. A WebSearch row got `{ detachedToolCall: true }` and I'm still waiting for the real result. When does it arrive?**

A second `tool_result` for that `tool_use_id` never comes. On Claude Code v2.1.287 or later, a WebFetch or WebSearch call can be moved to the background so that a message with `priority: 'now'` gets delivered. When that happens, the user message holding the call's `tool_result` has its `tool_use_result` set to `{ detachedToolCall: true }`.

The call hasn't been cancelled. It continues running, and Claude gets its result when it completes. For your interface, treat this message as the signal: label the row as moved to the background as soon as it shows up.